**Q: I'm new to contributing and have an idea for changing the Model Context Protocol spec. Should I just write it up and submit it?**

Do some groundwork first. Changes to the Model Context Protocol (MCP) specification go through a Specification Enhancement Proposal (SEP). Start by identifying which priority area of the MCP roadmap your idea belongs to. Next, raise it with the relevant Working Group, and then bring that group's support along with the proposal. For example, the roadmap updated 2026-11-16 assigns caching work to the Transports Working Group and server-initiated events to the Tasks & Events Working Group. SEPs that have a Working Group behind them and a clear line to the roadmap move fastest. The SEP guidelines describe the full process.